Before touching any code, the lead engineer of a fitness-coaching chatbot drafts a checklist of every money-saving trick she has heard of and plans to apply them all. On the Claude API, that list is the wrong starting point. The workload's shape decides which cost levers (changes such as prompt caching, batching or a different model) pay off, so the first job is a token profile showing where the tokens go.

There are two ways to build one. The preferred way is to measure it with the Usage and Cost Analytics API, when the organization's access allows. The fallback is to estimate it by reading the request-building code: system prompt and tool schema size, loop depth, media, response length, model and effort. Even with measured reports, she should read the code for structural facts that no usage report can show.